A new engineer inherits an on-call setup from a colleague who moved teams. He wants one place that says which system supplies metrics, which supplies logs and which holds the pager, and when that list was made.

In anthropics/oncall-kit, that file is `STACK.md`, a capability → connection map: each on-call capability is paired with the connection or channel that provides it. The fictional example in `examples/run1-webshop` shows it as the output of Phase 0, called Discover, written at the Phase 0 gate. A header line records when it was generated, for which channel and what probed it:

```markdown
Generated: 2026-06-02 · Channel: #checkout-oncall · Probed by: oncall-setup
```

Reading that line tells him the date, the channel and that `oncall-setup` ran the probes. The values shown here belong to the made-up web shop.